**Q: I'm new to OAuth. For the Zoom Team Chat user demo, do I have to copy and paste things by hand, or is there a cleaner way?**

The Team Chat runbook in the partner-built Zoom plugin (anthropics/knowledge-work-plugins) says to avoid a manual copy/paste flow for the user demo and to handle the OAuth callback inside the app. Its flow has five steps:

1. A UI button triggers the backend to generate the authorize URL with a `state` value.
2. The browser redirects to the Zoom consent page.
3. The callback validates `state` and exchanges the `code` server-side.
4. The token is stored where the UI expects it: a session, a database, or local storage for a demo.
5. The user is redirected back to the user demo.